Three token-saving changes went into a car-rental support agent in a single release: smaller damage photos, fewer tool definitions per request, and clearing of old tool results. The developer counts input tokens, sees them fall, and is ready to declare success.

A lower token count does not settle it. On Claude Platform, token-trimming levers interact with the prompt cache and with one another, so they have to be judged by net effect. The cache is a byte-exact prefix match over tools, then system prompt, then messages, and a change anywhere invalidates everything after it. The affected part is then written again instead of read; a write to the 5-minute cache costs 1.25x the input price, while a read costs a small fraction of it.

After each change, the developer should use cache diagnostics to confirm that the cached prefix survived, and compare the total run cost.